**Is a near match good enough for `issuer_url`?**

Our federation issuer's `issuer_url` has the same host as the `iss` claim in our JWTs, but the strings aren't quite identical. I figured the host was what counted.

**Answer:** A near match doesn't meet the requirement. In the Claude API, a federation issuer records an external identity provider that the organization trusts for the RFC 7523 jwt-bearer grant, and its `issuer_url` must match the JWT `iss` claim exactly. To compare them, read the stored value with the beta endpoint `GET /v1/organizations/federation_issuers/{federation_issuer_id}`. That call takes an OAuth access token with the `org:admin` scope and doesn't accept Admin API keys.